**Q: Can I check whether a request is too big before I pay Claude to process it?**

Yes, with the Claude API's token counting endpoint. It returns the exact input token count for a request without running inference, so you can gate, truncate or reject an oversize payload first. In the Anthropic Python SDK, with `client = anthropic.Anthropic()`, `MODEL` as your model ID and `payload` as the text to check:

```python
count = client.messages.count_tokens(
    model=MODEL,
    messages=[{"role": "user", "content": payload}],
).input_tokens
```

Compare `count` with a limit you choose before calling `client.messages.create`. One exception: `count_tokens` rejects server tools such as the tool search tool. For those requests, read the billed input from the `usage` of a request sent with `max_tokens=1`.